Summarizing a large document with `claude-opus-5-6` while using prompt caching needs no array of system blocks. The TypeScript request below keeps `system` as plain text and `content` as plain text, and neither has a cache marker attached. Its only caching instruction sits at the request level, which tells the Claude API to cache the last cacheable block. This recommended arrangement is automatic caching.

```typescript
import Anthropic from "@anthropic-ai/sdk";

const client = new Anthropic();

const response = await client.messages.create({
  model: "claude-opus-5-6",
  max_tokens: 16000,
  cache_control: { type: "ephemeral" },
  system: "You are an expert on this large document...",
  messages: [{ role: "user", content: "Summarize the key points" }],
});
```